**Canary**

A canary, in the Code Modernization plugin, is a deliberate one-line break placed in the new code. It must make tests fail. The point of the canary is to prove that the tests are able to fail at all. The break is intentional, it is limited to a single line, and it goes into the modernized code rather than into the legacy code.